**Quick checklist for making a Claude API eval setup deterministic?**

There are three steps:

1. **Pin seeds.** Cover any randomness in your setup, including stochastic simulators.
2. **Sort anything whose order matters.** Unordered iteration that reaches the model or the grader is the thing to look for.
3. **Use the sampling parameters you intend for production.** Run the eval with those values rather than with settings chosen only for the eval.

The goal is to strip out run-to-run variance that has nothing to do with the system under test, so that a difference between two runs isn't caused by your harness. Timestamp-dependent paths add the same kind of variance, so check for those while you are in the code.